# Design Note: Tracking Custom Tool Calls in a Rust Managed Agents Client

In a Claude Managed Agents session (beta), custom tools execute in the client's code. An `AgentCustomToolUse` event with `evaluated_permission` of `Allow` needs no waiting: the client runs the tool on `call.name` and the JSON `call.input`, then sends the output string with `user_custom_tool_result`. Two other situations require state.

## The approved map

A call marked `Ask` is handled in two stages. The client sends `user_tool_confirmation`, and if the decision was to allow, it parks the call in a `HashMap` keyed by ID. Execution happens later, when the server's `UserToolConfirmation` echo arrives with that `tool_use_id` and a result of `Allow`.

## The closed set

Event order is not guaranteed to put a call first: the server's `UserCustomToolResult` can precede the call it answers. A `HashSet` records every `custom_tool_use_id` that has a result, the same ID leaves the approved map, and a later call with that ID is skipped.

```rust
let mut approved = std::collections::HashMap::new();
let mut closed = std::collections::HashSet::new();

// Inside the match on stream events:
Event::AgentCustomToolUse(call) if closed.contains(&call.id) => {}
Event::UserToolConfirmation(echo) => {
    if let (Some(call), Decision::Allow) = (approved.remove(&echo.tool_use_id), echo.result) {
        run(&call.id, &call.name, &call.input).await?;
    }
}
Event::UserCustomToolResult(result) => {
    approved.remove(&result.custom_tool_use_id);
    closed.insert(result.custom_tool_use_id);
}
```

`Event` and `Decision` alias `BetaManagedAgentsStreamSessionEvents` and `BetaManagedAgentsUserToolConfirmationResult`. `run` is your closure that executes the tool and sends its result. Place the guarded arm above the general `AgentCustomToolUse` arm so it matches first; the general arm is where `approved.insert(call.id.clone(), call)` happens.